Rosa wrote a Claude Code plugin that helps her bioinformatics lab check sample sheets. Labs at two other universities have asked for it, and she is tired of emailing a new copy each time she fixes something. She wants them to install it by name and pick up her fixes.

What she needs is to publish it. For a Claude Code plugin, publishing means getting it listed in a marketplace, which is a JSON catalog naming plugins and the location each one is fetched from. Once a plugin is listed, other people install it by its name and can receive the author's updates.

Rosa has two ways to get there. She can run her own marketplace, or she can submit the plugin to Anthropic's directory. Sending the directory or a `.zip` remains possible, but that shares the plugin without publishing it.